**Delete External Storage through Claude Platform on AWS**

Delete External Storage (beta) is called through Claude Platform on AWS at the host `aws-external-anthropic.$AWS_REGION.api.aws`. The curl request is signed with SigV4 using AWS credentials, passes the session token in `x-amz-security-token`, and names the workspace in the `anthropic-workspace-id` header.

```bash
curl https://aws-external-anthropic.$AWS_REGION.api.aws/v1/organizations/external_storage/$EXTERNAL_STORAGE_ID \
    -X DELETE \
    -H 'anthropic-version: 2026-10-21' \
    -H 'anthropic-beta: efs-2026-10-01' \
    --aws-sigv4 "aws:amz:$AWS_REGION:aws-external-anthropic" \
    --user "$AWS_ACCESS_KEY_ID:$AWS_SECRET_ACCESS_KEY" \
    -H "x-amz-security-token: $AWS_SESSION_TOKEN" \
    -H "anthropic-workspace-id: $ANTHROPIC_AWS_WORKSPACE_ID"
```